For Claude to know how to use a skill's bundled scripts, references and assets, the skill's main file has to mention every one of them. That requirement is part of explaining how Claude should use the skill in practice, which is one of three things the file must cover. The other two are a statement of purpose in a few sentences and a description of when the skill applies. The plugin-dev plugin's skill-creator guide lists these as the questions that complete SKILL.md.